`context_management` (`contextManagement` in Java and PHP, `ContextManagement` in C# and Go) is left out when the Claude SDK tool runner builds an on-demand compaction request from its own parameters. On-demand compaction is the beta feature (`compact-2026-09-04`) in which your application asks Claude to summarize the conversation, and the API doesn't allow that field on the same request. If the runner's `context_management` contains a compaction edit, the runner can't compact on demand. Use one kind of compaction on any given runner.